Mei-Lin, a graduate student, is writing a simulation in Go for her thesis. She has just added a Go helper to Claude Code and is now searching for a way to switch it on. She expects to have to start something by hand each time she sits down to work on her code.

The helper she installed is the Go LSP (gopls) plugin, which integrates gopls, the official Go language server, into Claude Code. With this plugin, the language server activates automatically for `.go` files once the plugin is installed. The condition is the installation itself, which Mei-Lin has already done. Her simulation is written in `.go` files, so it is the kind of code for which gopls activates without her starting it.